# Decision guide: configuring thinking in the Claude Messages API

**Begin with the model.** The `Model` type names the model that will complete your prompt. Listed values include `"claude-opus-5-6"`, `"claude-sonnet-5-6"` and `"claude-fable-5-2"`, along with 18 more, and a plain string is also allowed. The choice matters here because both the accepted thinking `type` values and the behavior when you omit `thinking` depend on the model.

**Pick a configuration.** `ThinkingConfigParam` configures Claude's thinking and has four variants: `ThinkingConfigEnabled`, `ThinkingConfigDisabled`, `ThinkingConfigBetweenTools` and `ThinkingConfigAdaptive`. Where your model accepts the type:

- If you want Claude to decide when to think and how much, use `{"type": "adaptive"}`.
- If you want to set the amount yourself, use `{"type": "enabled"}`, which is manual extended thinking, and give a `budget_tokens` of 1,024 or more.

**Size your limit.** Thinking tokens count toward `max_tokens`, so account for them when you set that limit.

**Check the stop reason.** `StopReason` has eight possible values, and `"max_tokens"` is one of them. The other seven are `"end_turn"`, `"stop_sequence"`, `"tool_use"`, `"pause_turn"`, `"refusal"`, `"model_context_window_exceeded"` and `"schema_enforcement_failed"`.

**Choose the right usage field.** In the `MessageDeltaUsage` object, use `output_tokens` for billing questions, since it is the inclusive, authoritative total. For observability, read `output_tokens_details`, an `OutputTokensDetails` object or null. This read-only breakdown by category can show, for example, how many billed output tokens went to internal reasoning that may have been summarized before you received it.